**First thing to check when a Zoom integration on Windows misbehaves?**

Check the integration surface, meaning which Zoom path the project actually uses. That is step 1 of the "Meeting SDK Windows 5-Minute Preflight Runbook" in the Zoom plugin, a partner-built Claude plugin in Anthropic's knowledge-work-plugins repository. The runbook asks you to confirm that the project is a Meeting SDK embed path for Windows, and not one that uses only a REST `join_url`. This confirmation comes ahead of the runbook's later checks on credentials, lifecycle order, event and state handling, and cleanup.